Omar teaches a coding bootcamp and wrote an agent that sets up practice projects on his MacBook. He keeps the agent's shell commands sandboxed, yet he wants it to fetch a starter repository or begin a fresh one in the folder where it works. So far he has done that step by hand before every run.

Release 0.3.346 of the Claude Agent SDK for TypeScript added `sandbox.allowNewRepositories` to the `Settings` type. On macOS, this setting lets sandboxed commands clone or create git repositories in the working directory, which covers both of Omar's cases.

He adds `allowNewRepositories` under `sandbox` in his settings. The setting's effect is defined for macOS and for the working directory, so it suits his laptop and his project folder.